**A new MCP server was added and sessions stopped starting**

An agent in Claude Managed Agents gains a GitHub MCP server, and the next `sessions.create()` call returns a 400 that lists blocked hosts. One cause is the environment's network policy: it is set to `limited`, and the MCP servers that the agent declares are not permitted. There are two fixes in the environment config. Put every MCP server domain in `allowed_hosts`, or set `allow_mcp_servers: true`.